The polling loop and the results reader need attention too when a Go job moves its Claude Message Batch (Messages API requests handled asynchronously) onto `client.Beta.Messages.Batches`. The beta twins of the Claude Go SDK's types are not limited to creation. Status checks pass `BetaMessageBatchGetParams`, result retrieval passes `BetaMessageBatchResultsParams`, and the success case of the type switch matches `BetaMessageBatchSucceededResult`.

```go
stream := client.Beta.Messages.Batches.ResultsStreaming(ctx, batchID, anthropic.BetaMessageBatchResultsParams{})
defer stream.Close()
for stream.Next() {
    result := stream.Current()
    switch result.Result.AsAny().(type) {
    case anthropic.BetaMessageBatchSucceededResult:
        fmt.Println(result.CustomID, "succeeded")
    }
}
if err := stream.Err(); err != nil {
    log.Fatal(err)
}
```